**Mounting a 600-second Anthropic-audience token in a pod**

To give an EKS container a token file for Workload Identity Federation with the Claude API, the Pod names its service account and asks Kubernetes for a token with the audience `https://api.anthropic.com`, a 600-second expiration and the path `token`. A `readOnly: true` mount at `/var/run/secrets/anthropic.com` places it at the location given in `ANTHROPIC_IDENTITY_TOKEN_FILE`. The volume source that requests the token is `serviceAccountToken`, inside a `projected` volume.

```yaml
serviceAccountName: inference-worker
volumes:
  - name: anthropic-token
    projected:
      sources:
        - serviceAccountToken:
            audience: https://api.anthropic.com
            expirationSeconds: 600
            path: token
containers:
  - name: app
    image: your-registry/inference-worker:latest
    env:
      - name: ANTHROPIC_IDENTITY_TOKEN_FILE
        value: /var/run/secrets/anthropic.com/token
    volumeMounts:
      - name: anthropic-token
        mountPath: /var/run/secrets/anthropic.com
        readOnly: true
```